**Q: We're taking our Claude chat app on Vertex AI to production. My server receives the streamed text fine, but how do teams usually get it to the user's screen, and where does the chat history live?**

The typical production pattern is for the server to forward each text chunk to the client application immediately, through WebSockets or Server-Sent Events. Streaming delivers Claude's reply in small pieces as it is generated, and passing each one along on arrival lets users see the response appear in real time. The complete conversation history is maintained on your server. In the Python SDK, a stream opened with `client.messages.stream()` serves both needs: `stream.text_stream` yields the chunks to forward, and `stream.get_final_message()` returns the complete message to store once streaming completes.